**Our product already offers customers ZDR, and we reach Claude through a cloud platform. At what point in the user profile rollout should that come up?**

At the very start, ahead of any linking. If you offer end customers zero data retention (ZDR), plan how to separate traffic together with your Anthropic account team before you link a single account or project to the organization that holds your user profiles.

The order matters because you can't undo a link on your own. ZDR can also change how the link is made: on Amazon Bedrock, an AWS account that needs ZDR must always have its link started from AWS, and the account team can tell you how.